A backend engineer named Tomás has been messaging Claude privately in Slack all week. He wonders whose accounts the work runs on, who pays for it, and why a pull request that came out of the conversation doesn't list him as its author.

All three follow from how Claude Tag treats a one-to-one direct message (DM). A DM session runs with Tomás's own claude.ai connectors, and usage bills to his seat. The work is attributed to him, with one exception: pull requests, which the Claude GitHub App authors. That exception explains the author name he saw.

One more boundary matters. What Claude does in a DM sits outside channel and workspace memory. If Tomás wants work that accumulates as channel memory for later threads to build on, he should run it from his own Slack channel with Claude instead.